`YUVRawDataI420` is the frame type that the Zoom Video SDK passes to the `onRawDataFrameReceived` callback for raw video and share data. As the Zoom plugin's Video SDK Linux guide shows, the frame reports its dimensions through `GetStreamWidth()` and `GetStreamHeight()`. Its three buffers are read as `char*` through `GetYBuffer()`, `GetUBuffer()` and `GetVBuffer()`.

```cpp
virtual void onRawDataFrameReceived(YUVRawDataI420* data) override {
    int width = data->GetStreamWidth();
    int height = data->GetStreamHeight();
    char* yBuffer = data->GetYBuffer();
    char* uBuffer = data->GetUBuffer();
    char* vBuffer = data->GetVBuffer();
}
```